**Which team at an investment firm ends up working with Claude the most?**

Engineering and data teams, according to Anthropic's guide "The AI investment firm." The guide says they work with Claude more than any other team at the firm, and it describes them as the builders of the systems that every other team's agents depend on. Their work with Claude takes two forms. First, they write code with it. Second, they rebuild the firm's systems and data so that agents, and not only people, can work with them. The guide covers these teams in its back-office chapter on engineering, data, and security.